# Worked example: the MCP Inspector under Docker Compose on Linux

A developer on a Linux host, whose uid is not `1000`, wants the MCP Inspector to remember its servers and store secrets encrypted. Docker Compose is in use without Swarm. The image, `ghcr.io/modelcontextprotocol/inspector`, comes from GitHub Container Registry and is available for both `linux/amd64` and `linux/arm64`.

First comes the key that encrypts the Inspector's `secrets.json`. It goes into a file only its owner can read, located outside the data volume, the volume's backups and any repository:

```bash
mkdir -p ~/.config/mcp-inspector
(umask 077 && openssl rand -base64 32 > ~/.config/mcp-inspector/secret-key)
```

Next is the Compose file:

```yaml
services:
  inspector:
    image: ghcr.io/modelcontextprotocol/inspector
    ports: ["127.0.0.1:6274:6274"]
    volumes: ["mcp-inspector-data:/home/node/.mcp-inspector"]
    environment:
      MCP_INSPECTOR_SECRET_KEY_FILE: /run/secrets/mcp_inspector_secret_key
    secrets: [mcp_inspector_secret_key]
secrets:
  mcp_inspector_secret_key:
    file: ${HOME}/.config/mcp-inspector/secret-key
volumes:
  mcp-inspector-data:
```

The port entry keeps its `127.0.0.1:` prefix, just as `docker run --rm -p 127.0.0.1:6274:6274 ghcr.io/modelcontextprotocol/inspector` does, so the Inspector is published on loopback only.

One step remains because of the developer's uid. Compose secrets without Swarm are bind mounts, and they carry over the host file's owner and mode. The key file has mode `0600`, so uid `1000` must own it. The fix is to change the owner, not to loosen the mode:

```bash
sudo chown 1000 ~/.config/mcp-inspector/secret-key
```

The developer's secrets now survive restarts in encrypted form, which still carries moderate risk because they are on disk.